**Keeping Claude Science off servers and clusters**

Members can reach a server or cluster from Claude Science in two ways, so closing off both is what keeps it off those machines. On Team and Enterprise plans, an Owner does this by turning off **SSH** and **Remote Control**, listed under **Remote compute** in the Claude Science organization settings. Permitting only **SSH** is also a valid setup. Members need Claude desktop app 18.57950.2 or newer for SSH blocking to take effect, and the standalone app follows the same **SSH** setting.